Two tickets reach Fatima's help desk about the same Claude Code plugin, which connects to a hosted tool service. One colleague sees the connection refused outright. The other reaches the service, but the browser login keeps failing.

The plugin uses an SSE (Server-Sent Events) Model Context Protocol (MCP) server, and the plugin-dev mcp-integration reference has a list for each symptom. For a refused connection, it advises checking that the URL is correct and accessible, verifying that the HTTPS certificate is valid, checking network connectivity, and reviewing firewall settings. For failed OAuth, the browser-based login flow, it advises clearing cached tokens, checking the OAuth scopes, verifying redirect URLs, and re-authenticating. Fatima works through the network checks with the first colleague and the token, scope and redirect checks with the second.